# Refactoring walkthrough: making fields private in a Claude Java SDK schema class

A team uses structured outputs, the Claude API feature that makes responses follow a JSON schema, and lets the Claude Java SDK derive that schema from a class. The first version had two `public` fields, `trackingCode` and `carrier`. A style cleanup then hid both of them:

```java
static class Shipment {
    private String trackingCode;
    private String carrier;
}
```

This version breaks. The SDK's default is to take properties from `public` fields and `public` getter methods and to skip non-`public` ones, so `Shipment` now offers nothing. A schema class needs at least one property, and a class whose non-`public` members all lack `@JsonProperty` triggers a validation error.

Either a getter or an annotation restores each property:

```java
import com.fasterxml.jackson.annotation.JsonProperty;
import com.fasterxml.jackson.annotation.JsonPropertyDescription;

static class Shipment {
    private String trackingCode;

    @JsonProperty
    private String carrier;

    @JsonPropertyDescription("The code printed on the parcel label")
    public String getTrackingCode() {
        return trackingCode;
    }
}
```

For a `private` field exposed through a `public` getter, the getter supplies the name, so `getTrackingCode()` yields `"trackingCode"`. Had the method been given a non-conventional name such as `trackingCode()`, it would need `@JsonProperty`. The `carrier` field returns because `@JsonProperty` pulls a non-`public` field or getter into the schema.

The other Jackson Databind annotations help during the same cleanup. `@JsonIgnore` removes a `public` field or getter, `@JsonPropertyDescription` describes a field or getter, and `@JsonClassDescription` describes the whole class.

Other edits can cause the same validation error: deleting every field and getter, marking all `public` members with `@JsonIgnore`, or switching a field to a `Map` type, which generates an empty `"properties"` field.